**`cleanupPeriodDays` in Claude Code**

`cleanupPeriodDays` is the Claude Code setting that controls how long session data under `~/.claude` is kept. Transcripts, file history, plans, debug logs, caches, and similar files are deleted once they are older than this many days, as long as Claude Code can safely determine the retention period. The default is 30 and the smallest accepted value is 1. A value of `0` fails with a validation error. Automatic removal of orphaned worktrees uses this same age cutoff.